**Channel only** and **Full access** are the two values of Claude Tag's **How should Claude work in channels with guests** setting that let Claude reply in a Slack channel with a guest. **Channel only** runs Claude with channel-only access while a guest is present, and the channel's own instructions still apply. **Full access** gives the scope's full access: bundles, connectors and instructions from the workspace and the **Slack** page, along with repositories, memory and skills. Under every value, guests in the channel can read what Claude posts there.